**Can an MCP extension declare dependencies or be bundled with others?**

*I've read through SEP-2133 looking for how a Model Context Protocol extension requires another extension or a core version. Did I miss it?*

You didn't; SEP-2133, the MCP extensions proposal created 2025-01-21, leaves that out on purpose. Its admittedly incomplete list of gaps has three items. Schema: no mechanism for extensions to advertise how they modify the schema. Dependencies: nothing on whether or how an extension depends on core protocol versions or on other extensions and their versions. Profiles: no way of grouping extensions. The proposal considers these important but deferred them to get an initial extension structure off the ground, noting they may be added later. The current MCP specification and its changelog cover anything changed since finalization.